**Can I skip the stopped installs when collecting CA fingerprints after an MCP tunnel token leak in Claude Enterprise? Also, two installs share a cluster, so is one printout enough?**

No to both. The engineer prints the certificate authority (CA) fingerprint of each install of the tunnel, and that includes stopped installs and any that share a cluster or host. On Helm, run the command with each install's own name and cluster context. On Docker Compose, run it in each install's own deployment directory.

An added host uses its first host's CA, so it brings no separate CA to this part of the list. An Owner later compares the finished list with **Certificates** on the tunnel's page in claude.ai.